**Why a shared container does not bind developers**

Nothing in Claude Code demands a container, so a developer can start it directly on the host even when the repository contains a container definition. Closing that gap is a job for software allowlisting or device management tools that the organization operates. What a committed definition does achieve is a common Claude Code environment for everyone who adopts it, and the suggested one to commit for that purpose is the example dev container from the claude-code repository.